**Q: We passed our eval at `low` effort on our current Claude model. What next, jump two tiers down and keep `low`?**

Neither. Passing at `low` after sweeping effort on the current model is the condition for dropping exactly one model tier. After the drop, reset effort to that tier's default and sweep downward again, one notch at a time, checking the eval at each step.

Don't hardcode an effort level, because both the default and the supported range vary by model. Confirm which parameters and effort levels the target tier supports before switching. A tier with no `effort` support is evaluated at its single default only. Once there is no cheaper tier left, the model lever is exhausted and the stepping down ends.